# What a linked cloud account covers in Claude Platform

A linked cloud account is a cloud account that an organization has proved it administers, so that the Anthropic programs it is approved for can apply where it uses Claude. One such program is the Cyber Verification Program, which gives approved organizations more access. Without a link, Anthropic can't tell that a call from a given AWS account comes from the approved organization.

Three kinds of account can be linked: an AWS account, a Google Cloud project, and an Azure subscription. The thing linked is the account itself, and the kind of account determines which Claude platforms fall under the link.

| Linked item | Platforms covered | Count |
| --- | --- | --- |
| AWS account | Amazon Bedrock; Claude Platform on AWS | 2 |
| Google Cloud project | Claude Models on Google Cloud (Anthropic managed); Claude Models on Google Cloud (Google managed) | 2 |
| Azure subscription | Claude in Microsoft Foundry | 1 |

Coverage stays inside the item that was linked. The AWS link reaches Amazon Bedrock and Claude Platform on AWS in that account, and a second AWS account that needs the same programs is linked too. Likewise, a Google Cloud link reaches both the Anthropic managed and the Google managed offering in that one project. Azure is the simplest case, because a subscription maps to a single platform, Claude in Microsoft Foundry.

Coverage is also different from approval and from availability. An organization still needs approval for each program, and a link can't make a program work on a platform that doesn't offer it.